# Post-incident review: an MCP tunnel setup error that surfaced late (Helm)

**What happened.** An engineer replaced the setup-created certificate authority (CA) of a Claude Enterprise MCP tunnel. The tunnel's setup component keeps any CA it has stored, so a rerun alone yields no new one. After confirming that the tunnel had room for another CA, the engineer removed the stored CA in the cluster:

```bash
kubectl -n mcp-tunnel patch secret mcp-tunnel \
  -p '{"data":{"ca.crt":null,"ca.key":null,"ca-pending.crt":null,"ca-pending.key":null}}'
```

Setup was run at once, at the recorded chart version and digest and with no further edit (an Argo CD install would start a manual sync instead):

```bash
helm upgrade mcp-tunnel \
  oci://us-docker.pkg.dev/anthropic-public-registry/charts/tunnel:<chart-version>@<chart-digest> \
  -n mcp-tunnel \
  -f values.yaml &&
  kubectl -n mcp-tunnel rollout status deployment/mcp-tunnel &&
  kubectl -n mcp-tunnel get pods -l app.kubernetes.io/component=gateway
```

Setup failed. Requests still succeeded, so the engineer closed the ticket.

**Why nobody noticed.** The proxy goes on serving its current server certificate until that certificate expires. The daily renewal stays silent about the problem until 30 days before that date, which is when the team learned of it.

**Why it was serious.** Nulling those four Secret keys can't be undone, and nothing can renew the server certificate until setup passes.

**Actions.**

1. Treat any setup failure as a stop. Correct the error and run setup again before the next step.
2. Never skip **Serve the new certificate**. That step opens with an `openssl verify` check that the stored CA signed the stored server certificate. Work continues only when it prints `OK`, and any other result means that nothing gets revoked.
3. Stop accepting working traffic as proof that setup passed.